A `cache_control` marker in the Claude API may be attached to any of three parts of a prompt: tool definitions, system text blocks and message content blocks. Within messages, the accepted block types are `text`, `image`, `tool_use`, `tool_result` and `document`. Prompt caching is therefore not limited to the system prompt. In a multi-turn conversation, for example, the marker can go on the final content block of the latest turn:

```python
messages[-1].content[-1].cache_control = {"type": "ephemeral"}
```